Scripting an Amazon S3 bucket setup, or handling it across many workspaces, calls for a programmatic route to customer-owned storage in Anthropic's Enterprise Frontier Safeguards (EFS) beta. That route is the Admin API, which covers registering the bucket, checking it, and attaching it. A visit to the Claude Console remains necessary even then, because the Console is where the setup file comes from.